**Q: Ten minutes? A colleague claims that's how long my chat backend could sit waiting on Claude. I'd like something like 20 seconds.**

Your colleague is right about the default. Unless you configure it, a request made with the Anthropic Python SDK (`anthropic`) times out after 10 minutes. To shorten it, pass a float to the client's `timeout` argument. The value is read as seconds:

```python
import anthropic

client = anthropic.Anthropic(timeout=20.0)
```

That client has a 20-second timeout for its Claude API requests. When the limit is exceeded, the SDK raises `anthropic.APITimeoutError`. Timed-out requests are also retried according to `max_retries` (2 by default), so consider that setting when you budget your backend's total wait.